`switch r := result.Result.AsAny().(type)` is the Go SDK idiom for sorting Claude Message Batches API results by outcome. A request in a batch finishes as succeeded, errored, canceled or expired, and each outcome has its own type. `result` below comes from `stream.Current()` on the results stream.

```go
switch r := result.Result.AsAny().(type) {
case anthropic.MessageBatchSucceededResult:
    fmt.Println(result.CustomID, len(r.Message.Content))
case anthropic.MessageBatchErroredResult:
    fmt.Println(result.CustomID, r.Error.Error.Type)
case anthropic.MessageBatchCanceledResult:
    fmt.Println(result.CustomID, "canceled")
case anthropic.MessageBatchExpiredResult:
    fmt.Println(result.CustomID, "expired")
}
```